A realistic test value has to match real inputs in length, format and tone as well as in semantic content. The Claude Cookbook's Python notebook on synthetic test data therefore directs Claude to consider where each template variable's value will come from. It offers three possibilities: text written by a human end user, content downloaded from a website, or data extracted from a database. This instruction, phrased as noting who is responsible "in prod" for supplying values, is step two of the `<planning>` stage that comes before the generated test case.